A `user` message made up only of `tool_result` blocks counts as a user message for `clear_at: "next_user_message"`, the setting that makes a Claude Messages API system message turn-scoped (beta, header `mid-conversation-system-clear-at-2026-08-21`). No typed text is needed. A message like the one below clears any turn-scoped system message earlier in `messages`, so the model no longer receives that text.

```json
{
  "role": "user",
  "content": [{ "type": "tool_result", "tool_use_id": "toolu_01", "content": "..." }]
}
```

In a tool loop, every new round of results therefore ends the reminders from previous rounds.